An associate notices that a taxable account has wandered a little from its targets and assumes every gap should be closed. The portfolio-rebalance-review skill in Anthropic's Claude for Financial Advisors plugin takes another view: "Don't rebalance for rebalancing's sake."

It gives two reasons. Drift within bands, meaning an allocation that differs from target but stays inside its allowed range, is fine. And the tax costs of rebalancing can exceed the benefit.

For close calls the skill tells Claude to show the breakeven, the point at which the tax cost and the benefit of rebalancing offset each other. The associate and the supervising advisor can then see how near the decision is. Whatever trades do appear belong to a draft plan for the advisor to weigh, which the skill describes as not advice.